**Where the MCP Inspector web UI listens, and how to change it**

Out of the box, the MCP Inspector serves its web UI on `127.0.0.1`, port `6274`. A different port comes from the `CLIENT_PORT` environment variable, and a different bind address comes from `HOST`. Binding a wildcard such as `0.0.0.0` or `::`, however it is spelled, takes more than changing the address: `DANGEROUSLY_BIND_ALL_INTERFACES` is a required opt-in. Never pair that opt-in with `DANGEROUSLY_OMIT_AUTH`, since the web backend spawns processes and holds OAuth tokens and would then have no `/api/*` token check.